Every Friday, a design agency's project lead copies issue lists out of Linear by hand so an agent can write client updates. The agency would let the agent query Linear itself, provided the Linear key stays on the agency's server.

With Claude Managed Agents, declare a custom tool that has no credentials, and run the query in the orchestrator, the process reading the session's SSE stream. In TypeScript:

```ts
// Agent template
tools: [{ type: 'custom', name: 'linear_graphql', input_schema: { /* query, vars */ } }]

// Orchestrator
for await (const event of stream) {
  if (event.type === 'agent.custom_tool_use' && event.name === 'linear_graphql' && event.evaluated_permission === 'allow') {
    const result = await linear.request(event.input.query, event.input.vars) // host's key
    await client.beta.sessions.events.send(session.id, {
      events: [{
        type: 'user.custom_tool_result',
        custom_tool_use_id: event.id,
        content: [{ type: 'text', text: JSON.stringify(result) }],
      }],
    })
  }
}
```

Calls evaluated as `ask` or `deny` need separate handling. This shape also serves the `gh` CLI, local eval scripts, and anything else requiring host-side auth or binaries.